Wisedocs built its document verification pipeline on Claude Managed Agents. The company used cross-session memory, meaning memory that persists from one session to the next, to let its agents identify and remember recurring document issues, including ones the team had not thought about. Wisedocs reported that this sped up verification by 30%.